`/oc-status`, in the litigation-legal plugin of Anthropic's claude-for-legal repository, can place its status requests to outside counsel directly in Gmail. When the Gmail draft-creation MCP server is authenticated, the skill instructs Claude to create one Gmail draft per matter with `to`, `from`, `subject` and `body` filled in. Each draft stays in the Drafts folder, and the user reviews and sends it Monday morning. Should the Gmail MCP be unavailable or fail, the skill falls back to markdown-only drafts and tells the user.